The contract-review skill's SaaS example, part of Anthropic's Small Business plugin, gives a red flag (push back before signing) to the auto-renewal clause. Under that clause the agreement renews for successive one-year terms unless either party gives written notice of non-renewal at least 60 days before the current term ends. A customer who misses the window is committed to another year. The example advises asking for a 30-day opt-out or a reminder obligation from the vendor, or alternatively putting the opt-out deadline on the calendar right away.